**Waiting for an MCP task inside its tool call**

In Claude Code's terminal, as of version 2.1.319, a tool call that an MCP server chooses to run as a task goes straight to the background, and Claude hears the result once the task is done. To have Claude Code stay in the tool call and wait for the task there, without the immediate move to the background, use the environment variable introduced in that version: `CLAUDE_CODE_DISABLE_MCP_TASK_BACKGROUND`.